**Dx Xaf (Claude marketplace plugin)**

Dx Xaf is a plugin in the Claude marketplace that supplies skills for DevExpress XAF, short for eXpressApp Framework. According to its listing, the skills cover eleven areas: business model, business logic, controllers, views, editors, filtering, appearance, validation, security, reports, and performance. The listing names both EF Core and XPO as the technologies this coverage applies to.